On Monday morning the help desk at a university research lab gets a run of tickets: Claude Code stops at startup, even though everyone's LLM gateway key worked on Friday. A settings update went out over the weekend.

The wording on screen points to the cause. Both of the following messages appear when Claude Code managed settings pair a gateway credential with a forced-login key:

* `This machine's managed settings require a first-party login` is the message developers see in the general case, with `forceLoginMethod` or `forceLoginOrgUUID` in the file.
* `Administrator policy requires a Cloud gateway sign-in` appears instead when the file sets `forceLoginMethod` to `"gateway"` or sets `forceLoginGatewayUrl`.

The administrator opens the managed settings file, removes `forceLoginMethod`, `forceLoginOrgUUID`, and `forceLoginGatewayUrl`, and redeploys it. None of the three belongs next to `ANTHROPIC_API_KEY`, `ANTHROPIC_AUTH_TOKEN`, or `apiKeyHelper`.